# What stays in view: lists and results in Claude Code 2.1.319

Claude Code shows information to two readers, the developer at the terminal and Claude within the conversation. Release 2.1.319 adjusted what each of them sees.

The `/context` command at the terminal produces a table that Claude reads, and the release shortened it with two rules. Each list keeps its 10 largest rows. Tools from MCP servers that load on demand share a single row per server until they are called.

Claude in Chrome changed so that more stays in the conversation. Results from `javascript_tool` of up to 60,000 characters now remain there instead of being saved to a file. The release also changed how Claude in Chrome handles a brief disconnect: it waits up to 6 seconds for the session's own browser to return before it picks another one.

Two menus that the developer uses were reorganized as well. The `/model` picker had listed older models after the current ones, and 2.1.319 grouped them under a row called "More models". The `/tasks` list gained a row called "Earlier in this session", which holds finished subagents. From that row a developer can reopen a subagent and message it, and this remains possible after the subagent has left the list or after a restart.